Choose a token limit that sits under the model's context window, and measure the conversation against it as turns complete. The last response's `usage` gives one estimate of the next request, and the token counting endpoint gives another when you send it the same messages. Once the number passes your limit, ask Claude for a summary while the conversation still fits the window. Your code controls that moment, and any finished turn qualifies, in the Claude API beta called on-demand compaction (header `compact-2026-09-04`).